A home-grown coding agent assembles its own `messages` array and sometimes rewrites old turns. Its author wants to locate every such edit before pointing real users at Claude Fable 5.2.

The edits matter because on Claude Fable 5.2 each `thinking` block is valid only against the `system` prompt, `tools` and messages that came before it. If any of those changed, sending the block back fails the prefix check and by default returns a 400 error.

A test session reveals the offenders. Run it against `claude-fable-5-2` with the `thinking-binding-controls-2026-08-01` beta header and `prefix_mismatch_behavior: "drop_block"`, which drops affected blocks and continues. Log `input_transformations`, then fix every `prefix_binding_mismatch` entry.

This test is for code that builds `messages` itself. Nothing changes when Claude Code, claude.ai, Claude Managed Agents or the Claude Agent SDK manages the history.